# Decision guide: running Claude Code 2.1.285 through a gateway or custom endpoint

Claude Code, Anthropic's agentic coding tool, can send its requests somewhere other than the default address. The questions below match a setup to the changes made in version 2.1.285.

**Do you set a custom `ANTHROPIC_BASE_URL`?** Sessions behind one now use the 1M context window of models that have it, which are Opus 4.7+, Sonnet 5+ and Fable. Find out whether your gateway stops at 200K. If it does, run this command:

```
/autocompact 200k
```

**Does your base URL use a non-default port on Bedrock, Mantle or Claude Platform on AWS?** Requests to such a URL were changed to include the port in the Host header that is signed with SigV4.

**Do non-streaming fallback requests time out?** The new environment variable `CLAUDE_CODE_NONSTREAMING_TIMEOUT_RETRIES` caps how many times a non-streaming fallback request is re-sent after it times out.

**Does an SDK application need a sign of life during that fallback?** Turn partial messages on. With them on, a `ping` stream event arrives every 30 seconds during a non-streaming fallback request. This applies on the Anthropic API, on Claude Platform on AWS and on gateways.

**Should a machine be held to particular providers?** An administrator can use the `allowedProviders` managed setting, added in this version, to limit the API providers available to that machine. A custom endpoint and a Cloud gateway are two of the eight choices. The other six are the Anthropic API, Bedrock, Mantle, Vertex AI, Foundry and Claude Platform on AWS.